**Dismissing, resuming, and adding mail later: how risk detection treats earlier events**

Risk detection on a self-hosted Claude Managed Agents server reviews agent sessions in checks, flags high-risk sessions, emails about new ones, and can pause agents automatically under a rule. Three behaviors depend on what happened before the current check.

The first concerns mail configuration. Sessions that a daily check found while the server had no `mail` settings are never emailed about. Adding `mail` settings afterward doesn't produce messages for those earlier findings.

The second concerns dismissal. After you dismiss a flagged session, risk detection emails about it only if a later review flags it again.

The third concerns paused agents. Resuming an agent doesn't exempt it from the rule for pausing agents automatically. As long as the agent meets that rule, the next check can pause it again.

The first two behaviors matter for diagnosis, because a missing email counts as a delivery problem only when an email was due. If one was due and didn't arrive, send a test email and search the server log for two strings:

```text
risk detection email
refused some addresses
```

A different symptom has a different fix. When the emails arrive but contain no link to the console, set `console.url` and apply the change to the server.